An eval of a Claude application can end up blaming the model for things the model never did. This happens when an infrastructure error, a delay from retrying, a tool that broke or a response that got truncated is recorded in the column meant for real model results. Among the failure modes of the harness, which is the code surrounding the model call, this is the central one, and it is called conflation.